**How should I lay out the table of options after testing lots of speed-ups on my Claude API workload?**

In a measured latency search, where many changes to a Claude API workload are weighed against each other on an eval, the options table gets one row for each lever you looked at. A lever is a change that might cut latency, such as caching or a different model. The header has five columns:

```
Option | What it moves | Status | Result: seconds, quality, cost | Note
```

"Looked at" is wider than "tested". A lever you considered and never ran still gets its own row, with the status "not tried" and the reason. Seconds, quality and cost share the single Result column.